**Won't asking Claude Code to write tests first in a cloud session just slow everything down? And do I even get the tests at the end?**

It does take longer than a simple code change, but you don't have to wait on it. A Claude Code cloud session runs on cloud infrastructure, so a test-driven task, where Claude writes tests and then code to pass them, can finish in the background while you work on other things. You do get the tests: when you review the pull request, the tests and the implementation are both there and ready. Because those tests pass, you also have grounds for confidence that the solution works.